**What the `~~` names mean in the Common Room plugin**

*Q: I was reading the files of the Common Room plugin in anthropics/knowledge-work-plugins and kept seeing things like `~~calendar`. Is that a typo or some kind of markup?*

It is deliberate. The Common Room plugin, a partner-built plugin in the anthropics/knowledge-work-plugins GitHub repository, writes `~~category` in its files as a placeholder. The placeholder stands for whatever tool the user has connected in that category. So `~~calendar` means the calendar you connected, and `~~conversation intelligence` means the conversation intelligence tool you connected, such as Zoom or Gong. Those are the two connector categories that the plugin lists. Common Room itself remains the primary data source that the plugin is built around.